Invoices from a white-label tutoring platform pass model costs through to client schools. After adding newer models next to Claude Opus 4.8, the developer finds that charges for reused prompt text no longer match his formula, which multiplies the input price by one constant.

Prompt cache reads do not share one rate across Claude models. On Claude Opus 4.8 a read costs $0.50 per million tokens, 10% of the $5 base input price. Other models use smaller fractions:

- **5%:** Claude Opus 5.6, Claude Opus 5.5, Claude Sonnet 5.6, Claude Sonnet 5.5
- **2.5%:** Claude Fable 5.2, Claude Mythos 5.2, Claude Fable 5.1, Claude Mythos 5.1

The formula needs a per-model percentage. On Claude Opus 5.6, 5% of the $4 input price is $0.20 per million tokens. On Claude Fable 5.2, 2.5% of $8 is also $0.20.